**Mint Security's Claude integration**

Mint Security provides contextual runtime security for AI agents and is among the platforms integrated with the Claude Compliance API. Mint uses the API to apply organization-specific visibility, context, and policy controls to how teams use Claude. The Compliance API is Anthropic's interface for monitoring Claude activity from outside security and compliance tools, and it is available to Claude Enterprise plans and Claude Platform customers. A Mint Security setup guide covers the connection.